**How to order the steps in a Zoom webhook handler**

The webhooks troubleshooting guide in the Zoom plugin for Claude, part of Anthropic's knowledge-work-plugins repository, lists fixes for signature failures and for duplicate events. Put in the order that a request meets them, those fixes describe a handler.

1. **Capture the raw body first.** Save the request body bytes before any JSON parsing takes place. The signature must be verified against those exact bytes, because a body that has been parsed and re-serialized can differ in whitespace or key order and will then fail the HMAC check (the keyed hash comparison behind the signature).

2. **Validate two headers.** Check both `x-zm-signature` and `x-zm-request-timestamp`. Reject a request whose timestamp is stale. This is replay protection: it stops an old request from being accepted when it is sent again.

3. **Acknowledge, then enqueue.** Respond as soon as possible and place the real work on a queue to be done afterwards. Timeouts lead Zoom to retry delivery, and an integration that receives those retries can process the same event multiple times.

4. **Deduplicate before acting.** Make the handler idempotent, meaning that handling an event twice has the same effect as handling it once. The guide's method is to dedupe by event ID or timestamp together with identifiers from the payload.

Steps 1 and 2 address the 401 or "Invalid signature" problem, while steps 3 and 4 address timeouts, retries and duplicate events.